trade-study-report, a skill in the Claude for Manufacturing plugin, lists the kinds of requests it is meant to handle. Its description names five example phrasings: "compare these options," "write the trade study," "which design should we pick," "score these against the requirements," and "how sensitive is this decision to the weighting." They range from choosing between designs to testing how much a choice depends on the weights given to each criterion.